**Q: What goes in the handoff package for a Google Cloud customer who's hosting their own Enterprise Frontier Safeguards bucket?**

Three items: the Cloud Storage setup steps, the Terraform file, and the two `terraform` commands from the Claude Console, which carry the customer's user profile ID. Include a note on scope. The customer does only the Google Cloud steps, using the file and commands that you gave them, and the remaining Enterprise Frontier Safeguards (EFS) setup steps are yours. If something fails, they bring it to you. Tell them also that their folders sit under `<organization ID>/<user profile ID>/`.